A freight-quote agent runs on Claude Managed Agents, and its developer wants to click from "my code sent a message" down to "the agent did the work". He needs to know how the rows nest.

With OpenTelemetry tracing set up for both the Anthropic SDK and the Claude API, a request that starts agent work produces three levels of spans:

```text
anthropic.sessions.events.send      CLIENT, from the SDK
  anthropic.sessions.events.send    SERVER, from the API
    anthropic.session.turn
```

The SDK's `CLIENT` span is the parent of the API's `SERVER` span of the same name. The turn that the request starts is a child of that server span. A turn span can keep running after the server span ends, so the end of the send request doesn't mark the end of the agent's work. The client span appears only with SDK tracing.